**Q: I picked Freeform in the agent-sdk-workshop and now my mind's gone blank. I'm a developer who also fields questions from coworkers all day. Any project suggestions?**

Two of the ideas suggested for the Freeform breakout in Anthropic's agent-sdk-workshop fit that mix. The first is a release notes writer, which uses the `code` tools to read changelogs and the `writer` sub-agent to polish the result. The second is an internal help desk, a lighter version of customer-support aimed at employee questions. Freeform has nothing pre-selected, so for either project you choose the components in `config.py`, write the system prompt from scratch, and copy mock data from another breakout or create your own.